Closed and reconciled books come before any tax preparation in Anthropic's Small Business plugin. An owner who states that the period is already closed, for instance by saying "books are closed, now do the 1099s," can have the tax-season-organizer skill used directly. Every other tax request goes through a check that the books are closed and reconciled before that skill runs, and the command that performs this check is `/tax-prep`.